**Answering each Claude Managed Agents custom-tool call only once**

One result per custom-tool call is the goal when an application services a Claude Managed Agents session paused at `requires_action`. The MongoDB Atlas fraud-review example in the Claude Cookbook (Python SDK) reaches it with two checks: an event ID that was answered before is passed over, and so is an ID with no stored `agent.custom_tool_use` event in the `pending` dict. After computing a result, the loop marks the ID and then posts through its `send` callback. The function is `run_gate_loop`, and its record of answered IDs is the `responded` set.

```python
responded: set[str] = set()
# after computing result for event_id:
responded.add(event_id)
send(event_id, result)
```